Requests and responses use different spellings for the rate limit group type on version `2026-10-21` of the Anthropic Admin API. Filtering still uses the query parameter `group_type`, which is unchanged. Reading the result is different: responses that list organization or workspace rate limits, or that set a workspace's limits, drop `group_type` without raising an error, and the value is found at `group.type`.